**A proof that never got written, and a label that took too much thought**

Consider two truncated Claude API responses. One was a tricky proof where the reasoning mattered, so the fix is a larger `max_tokens`, the limit shared by thinking and text. The other was a simple labeling task where the reasoning added nothing, so lowering effort is the better fix. If the proof request spent every available token on thinking, that work can go on: Claude can continue the same reasoning in a further request through Resumable Messages.